**Q: How are you supposed to catch an agent misbehaving in small ways that never cross an alert threshold?**

That is the job of Advanced-tier anomaly detection in Anthropic's Zero Trust for AI agents guide, described as machine learning-based behavioral analysis with contextual awareness. You deploy ML models trained on normal agent behavior and feed in context, including time of day, user activity and business cycles. The aim is to detect subtle anomalies that threshold-based approaches miss. The guide treats Advanced as aspirational for most organizations, but as the baseline for those with high-risk deployments or stringent regulatory requirements.